# Design note: planning access for a Claude Tag rollout

Claude Tag, available on Team and Enterprise plans on Anthropic's first-party service, puts Claude in Slack. A rollout involves two separate access decisions: who may use Claude, and what Claude may reach.

## Who may use Claude

The default is open. Everyone in the Slack workspace paired with the Claude organization can tag `@Claude` in a channel, and individual Claude seats aren't required for that. Narrowing the audience is an Owner's decision, with two options:

- limit use to people in the Claude organization
- on Enterprise only, limit use to specific roles

Whichever restriction is chosen also applies in group DMs, whose work bills to the organization's usage balance.

## What Claude may reach

Repositories, ticketing systems, data warehouses and custom tools become reachable through Claude Tag connectors, plugins and skills. Either an Owner or a Claude Tag admin can configure them, at one of three scopes:

| Scope | Applies to |
|---|---|
| All of Slack | the organization's whole Slack setup |
| One workspace | a single Slack workspace |
| One channel | a single channel |

A team could, for instance, configure a ticketing connector for a whole workspace and a data warehouse connector for one analytics channel.

## Personal connectors sit outside this plan

Connectors that members hold on their own claude.ai accounts aren't part of the admin configuration. Claude can use them in a channel for that member's own requests, after the member allows it. Access that a whole channel relies on therefore belongs in the admin-configured connectors, plugins and skills.